**Q: I came across something called tres-erp-rule-suggestions. What is it, and where does it come from?**

A: It is a skill in the TRES Finance plugin for Claude Code, kept in the anthropics/claude-plugins-community repository on GitHub at `tres-finance-plugin/skills/tres-erp-rule-suggestions/SKILL.md`. The skill walks a user through creating ERP accounting rules for a crypto organization on the Tres Finance platform. Those rules map every transaction type to the correct entries in the organization's chart of accounts, and the mapping uses a layered rule engine. Inside the file, the skill is titled "ERP Rule Suggestion Engine" and casts Claude as an ERP rule mapping assistant. The plugin's README summarizes it as "ERP rule mapping for accounting entries."